A policy assistant usually wants quick lookups, but once in a while her director asks for everything that can be found on an issue. She wants to know what wording brings in the heavier tool in the Parallel plugin for Claude. The description of the `parallel-deep-research` skill sets a strict trigger: it tells Claude to use the skill only when the user explicitly says 'deep research', 'exhaustive', 'comprehensive report' or 'thorough investigation'. The description notes the trade-off, which is that this skill is slower and more expensive than parallel-web-search. Under that instruction, a plain request to look something up should not start deep research. When the director's request arrives, she can ask for a 'comprehensive report' in those words and expect a longer wait and a higher cost than parallel-web-search.